**Who gets rid of the setup token we requested while repairing our Claude Enterprise MCP tunnel's ID, and where? I'm the platform engineer, not an org Owner.**

Ask an Owner or Primary Owner. They open the correct tunnel's page from **Organization settings > Tunnels** in claude.ai and, under **Setup tokens**, revoke each setup token that you got for that tunnel. A token that already shows as revoked needs no action.

Your part is in the cluster: on a Helm install, delete any `tunnel-setup` Secret. This step belongs to every domain or ID correction, whether or not a second tunnel was involved. If yours is a research preview tunnel, the instructions apply only on release 3.0.0 or later.